**"Generative AI fundamentals" video: contents**

The "Generative AI fundamentals" video belongs to the Claude Academy lesson of the same name, in the AI Fluency Framework Foundations course. It walks through how large language models (LLMs) like Claude work, and it explains how these systems learn through pre-training and fine-tuning. The video also discusses concepts such as context windows and emergent capabilities.